**Worked example: a payer-rules question at Medallion**

Medallion's credentialing, licensing, and payer enrollment automation relies heavily on arcane, undocumented rules, including state-specific regulations, and its engineers need those rules settled before they can codify a process into the product. The company uses Claude Tag (beta), Claude working in Slack as a teammate, to field such questions. The path below follows Anthropic's September 14, 2026 description.

**The question.** An engineer needs to know which payers require a minimum number of credentialed providers before a group can enroll, and asks in Slack.

**The first answer.** Claude Tag responds using what experts have said before, along with historical data and unstructured internal resources.

**The uncertain case.** Medallion CTO Armaan Sarkar described what Claude Tag does here: "When it isn't confident, it tags in the right expert, and their response becomes the basis for future answers on related topics." A later engineer asking something related therefore benefits from the expert's reply. Anthropic's article says this arrangement breaks the knowledge silo, with expertise building up in the channel instead of in one person's head.

**Human oversight.** Claude Tag is not the sole voice in the thread. In-house experts oversee and correct its answers, and anyone at Medallion can audit the Slack channel where every exchange happens.

**The downstream check.** Medallion's systems use the resulting policies to take actions. Those actions are audited and validated on their own, so Claude Tag's outputs get checked again after they leave Slack.